A data engineer at a logistics company has just been given a Claude Enterprise seat that includes Claude Code. Her laptop runs Windows, and the install line a colleague pasted into chat, which starts with `curl`, is the one meant for macOS, Linux and WSL. She works in PowerShell and wants the right command for her machine.

Claude Code has a separate installer command for Windows (PowerShell). She opens a PowerShell window and runs:

```powershell
irm https://claude.ai/install.ps1 | iex
```

Her colleague's command, `curl -fsSL https://claude.ai/install.sh | bash`, applies to macOS, Linux and WSL, so each person picks the one matching their operating system. Installing is only the first step: she then types `claude` in the terminal and signs in to connect Claude Code to her enterprise account.